**Question:** What's Claude Haiku 4.5 meant for? I assumed Haiku models were only for trivial jobs that need no real reasoning.

**Answer:** That assumption undersells it. Claude Haiku 4.5 launched on October 15, 2025, and Anthropic described it then as its fastest and most intelligent Haiku model, with near-frontier performance. The "fastest and most intelligent" ranking refers to the Haiku line at the time of launch.

Anthropic named three kinds of workload as ideal for Claude Haiku 4.5: real-time applications, high-volume processing, and cost-sensitive deployments that require strong reasoning. A live chat feature is an example of the first, and classifying a large stream of support tickets is an example of the second. The third speaks to your concern, since it pairs tight budgets with a need for strong reasoning.